**Q: Does Anthropic store the memory tool's data and run the bash commands for me? And is the wait tool the same sort of thing?**

All three are client tools on the Claude API, which means Anthropic defines the schema and your application does the executing. When Claude calls memory or bash, your code performs the operation. These client tools need no beta header:

| Tool | `type` |
| --- | --- |
| Memory | `memory_20250818` |
| Bash | `bash_20250124` |
| Text editor | `text_editor_20250728`, `text_editor_20250124` |
| Browser use | `browser_toolset_20260801` |
| Wait | `wait_20261101` |

The wait tool is part of the async tools feature. You declare any of these in the request's `tools` array, and model support differs by tool and by version, so verify it for the model you target.